**Matching a context symptom to a Claude API feature**

When an agent's entire conversation has become too large, the remedy on the Claude API is to squeeze all of it into a summary, which is compaction. If the trouble is old file contents or API responses that could simply be requested again, removing them from within the window is enough, and that is tool-result clearing. Findings that must still be available in a later session have to be stored outside the context window altogether, which is the role of the memory tool. Compaction and clearing each require a beta header (`compact-2026-01-12` and `context-management-2025-06-27` respectively), while the memory tool requires none.